An office manager at an architecture firm had been tracking the basic steps for launching Claude Cowork in a spreadsheet he built himself, and he wasn't sure he had covered everything.

The Cowork setup checklist on Claude Academy fits this need. It sits under "Plan your rollout" on the "Set up and govern Cowork" page, and its purpose is to get the fundamentals in place so that a team can start using Cowork.

One detail affects how he should use it: the checklist saves progress in the browser he is working in. If he begins on his desktop computer on Monday and wants to pick up where he stopped on Wednesday, he should return in that same browser, where his progress is kept.